# Replacement, Not Merging: How Lists Behave When You Send Them

Three requests in Claude Managed Agents (beta) on Amazon Bedrock substitute what you send for what was there. Treating any of them as a partial patch can loosen a restriction or change which agent version runs.

**An agent update replaces `tools`** (C# and Go: `Tools`). Include everything that you want to keep. A toolset's per-tool settings live in `configs` entries (C# and Go: `Configs`), and an entry that you omit is dropped. Its tool then takes the toolset's settings, including whether it is enabled, so a tool that the entry had disabled can become available.

**A session's tool override replaces the agent's tools.** Suppose that a person must approve calls, which is the `{"type": "always_ask"}` policy. For a new agent, that setting belongs in the request that creates the agent. A session that overrides the tools doesn't inherit it, so the override needs the same setting.

**A coordinator update replaces its agent list.** A coordinator is an agent of the `coordinator` multiagent type, which lists other agents. Take one that lists `researcher`, `drafter` and `checker`, where `drafter` has a new version. The update that names this version must send all three agents.

Versions need care in that request as well. An entry with no `version` (C# and Go: `Version`) moves to that agent's latest version. To change only `drafter`, resend `researcher` and `checker` with the `version` values that they already have.

For both kinds of update, a practical method is to read the current object, edit the one part that needs to change, and send the complete list.